**How do I see which skills I have through the Claude API?**

Call the List Skills endpoint, `GET /v1/skills`. It belongs to the beta part of the Claude API reference, and it answers with a list of skills split into pages, so one call may not show everything.

```bash
curl https://api.anthropic.com/v1/skills \
    -H 'anthropic-version: 2026-10-21' \
    -H "Authorization: Bearer $ANTHROPIC_API_KEY"
```

The skills arrive in the `data` array. With no query parameters, a page holds the default of 20 results. When the response's `next_page` field holds a token, more skills are waiting, and you fetch them by sending that token as the `page` query parameter. A `next_page` of `null` means you have reached the end.